Once the first round with AI has produced output, three points get reviewed: the competency that came naturally, the one that caught the learner off guard, and a single change to make on the next pass. The competencies in question are Delegation, Description, Discernment, and Diligence. In Claude Academy's AI Fluency for Builders course, this review is the "Reflect" step, the third part of the exercise on the 4D Framework for AI Fluency.